**Out of stock versus never sold in commerce-agents**

Two situations need separate handling in an Anthropic commerce-agents backend. If the store does not carry something at all, the backend uses `NotOffered` and the `enable_*` switches. If instead a customer tries through `add_to_cart` to buy a real variant that cannot currently be purchased, the cart stays unchanged and the executor passes along a message made up solely of ids, identifying the item that is out and the sibling variants still in stock. That second case is signalled by raising `Unavailable`.